**Architecture decision record: run Claude Managed Agents tools on our own machines**

**Context.** Our agent compiles and tests code, and we want those commands to execute on infrastructure we operate. Today its sessions use a cloud environment, where Anthropic provides the containers. Each session attaches resources, which in Managed Agents come in three kinds: files, GitHub repositories and memory stores. We depend on a memory store (`type: "memory_store"`, up to 8 per session) because it is the kind that carries memory from one session to the next.

**Decision.** Create an environment with `config: {type: "self_hosted"}`, known as a self-hosted sandbox.

**What moves.** Tool execution moves. `bash` commands, file operations and code will run inside a container that we control. The link to it is a worker that polls outbound.

**What stays.** The agent loop remains on Anthropic's side. This decision relocates the place where tools run and does not turn the whole agent into something we host.

**Consequences.**

1. Egress becomes our responsibility. The environment's `networking` block does not apply to a self-hosted sandbox, so the `limited` policy we use in the cloud has no counterpart to copy over. Outbound rules have to be set in our own infrastructure.
2. We must operate the container and the worker.
3. Our resource setup cannot be assumed to transfer. Mounting of `file` and `github_repository` resources behaves differently under self-hosting, and memory stores do too.

**Follow-up.** Before cutover, verify each resource kind in the new sandbox, beginning with the memory store, since cross-session memory is the behavior we rely on most.